# Four misconceptions about writing Agent Skills

Agent Skills are instruction packages, centered on a `SKILL.md` file, that Claude loads when a task calls for them. Some habits from ordinary writing work against their authors.

**"Varied vocabulary makes a Skill read better."** Rotating among "extract", "pull", "get" and "retrieve" is bad practice, and so is calling one thing a "field", "box", "element" and "control" in turn. The same goes for "API endpoint", "URL", "API route" and "path". One term, kept throughout, helps Claude parse and follow the instructions.

**"A cutoff date keeps instructions accurate."** A rule such as using the old API before August 2025 and the new API afterward will become wrong. State the current method directly and place legacy details under an "Old patterns" heading, where the history stays available without cluttering the main content.

**"A careful description replaces examples."** When output quality depends on seeing samples, input/output pairs show the wanted style and depth more clearly than description alone. They work in a Skill as they do in regular prompting.

**"Strict and flexible templates need different outlines."** The two example report templates have the same headings:

```markdown
# [Analysis Title]

## Executive summary

## Key findings

## Recommendations
```

They differ in what sits under each heading. The strict template fixes a one-paragraph overview, three findings with supporting data, and numbered actionable recommendations. The flexible one offers placeholders such as "[Tailor to the specific context]" and closes with "Adjust sections as needed for the specific analysis type."